**Checking a `model` value before adding `resumption`**

Adding `resumption` to a Claude API request makes sense only if the request's `model` is on the supported list. The single Haiku entry is `claude-haiku-5-5`. Sonnet users can pick `claude-sonnet-5`, `claude-sonnet-5-5` or `claude-sonnet-5-6`. For Opus, the choices are `claude-opus-4-8`, `claude-opus-5`, `claude-opus-5-5` and `claude-opus-5-6`. The rest are `claude-fable-5`, `claude-fable-5-1`, `claude-fable-5-2`, `claude-mythos-5`, `claude-mythos-5-1` and `claude-mythos-5-2`. Those fourteen IDs are the models that support Resumable Messages, which is in beta.